**Q: All our Claude usage goes through a cloud provider and we've never paid Anthropic directly. Can we still get into the Cyber Verification Program, and do we need to hand over a credit card?**

You can apply to the Cyber Verification Program (CVP) with a cloud account if you use Claude Platform on AWS, Claude Platform on Google Cloud, Google Cloud Agent Platform, or Microsoft Foundry. Amazon Bedrock also qualifies, but only if you have a data retention exemption that covers CVP.

An Anthropic account is still required. Creating one is free and needs no billing information. The account alone doesn't unlock the application, though: you can't apply until you either link a cloud account or buy Claude Console credits.